# Questions and Answers: Keeping a Directory Snapshot from the Claude Compliance API

*How does a snapshot stay current as organizations come and go?*

List organizations again at intervals through `/v1/compliance/organizations`, and read every page on every run by following the `next_page` token. The Compliance API's Activity Feed, its record of events, gives a second signal. It reports membership events as `org_parent_join_proposal_created`, `org_join_proposal_decided`, `org_deletion_requested`, and `org_deleted_via_bulk`.

*What should the snapshot's role column hold?*

User records from `GET /v1/compliance/organizations/{org_uuid}/users` have an `organization_role` field, which gives the user's built-in membership level in that particular organization. It takes one of nine values: `primary_owner`, `owner`, `admin`, `membership_admin`, `billing`, `developer`, `claude_code_user`, `managed`, or `user`.

*Does that field reveal custom roles?*

It does not. Custom role-based access control (RBAC) assignments come from List roles and are independent of `organization_role`, so keep them in a separate column.

*How does the snapshot feed eDiscovery work?*

A typical flow starts from the users of one or more organizations and narrows them by comparison with records that you hold outside Claude. The user IDs that remain become inputs to chat and project queries.

*Which credential does the refresh job need?*

It needs a Compliance Access Key with two scopes: `read:compliance_org_data` for the organization list and `read:compliance_user_data` for the user lists. If the key covers the parent organization, it returns data for all the linked organizations below it.